**Can Claude compare us with competitors using Socialinsider data? I heard it can.**

You heard correctly. According to the Socialinsider plugin's listing in the Claude marketplace, benchmarking competitors is one of three tasks you can hand to Claude after the plugin brings in your data. The other two are auditing social media profiles and recapping campaigns. The order described is data first, analysis second: the plugin pulls live engagement, reach and follower data from your Socialinsider account, and then you have Claude do the audit, the benchmark or the recap. Socialinsider's analytics, as listed, cover Instagram, Facebook, TikTok, YouTube, LinkedIn and X.